**Q: I pictured Claude watching my browser window like a screen share. If it isn't, what does it go on when choosing its next move?**

It goes on the results you return. With the Claude API's browser use tool (`browser_toolset_20260801`), the browser runs in your application and nothing runs on Anthropic's side. A supported model such as `claude-opus-5-6` reads the `tool_result` blocks in your latest request: page text, accessibility trees, screenshots and tab state. If it needs more, it sends another round of member tool calls, the individual operations like `read_page` or `left_click`, with `stop_reason: "tool_use"`, and you run those and report back. Otherwise it finishes with a text response to the user.